An appliance repair assistant started out with three manuals in its prompt and gave precise answers. The team then loaded every manual they owned, reasoning that it all fit, and technicians began reporting that small details were missed more often.

This symptom has a name: context rot. The context window is the text Claude can reference while generating a response, and a larger window does let the model handle longer and more complex prompts. More context isn't automatically better, though. As the token count grows, accuracy and recall degrade.

On the Claude API, choosing what goes into the context is just as important as how much space is available. For this team, that means sending the manuals for the appliance being repaired and leaving the unrelated ones out of the request, even when the window has room for them.